# How to speak a prompt in Claude for iOS or Android

Dictation is the feature of the Claude mobile apps that lets you say a prompt aloud in place of typing it. It works in both Claude for iOS and Claude for Android, and the steps are the same in each.

1. Open the Claude app on your phone.
2. Begin a new chat.
3. Find the microphone icon on the right side of the chat input field and tap it.
4. If you have never dictated before, the app needs you to select your preferred language at this point. The choice is not permanent, because you can change it later in Settings.
5. Say your prompt.
6. Tap the arrow icon to send it.

At the last step you have a second option. Tapping the "X" icon cancels the dictated prompt, and nothing is sent to Claude. Use it when you misspoke, lost your train of thought or decided not to ask.

After you send, your words show up automatically as text in the chat window. Claude's answer also arrives as text, so you read the reply on the screen. Dictation changes how the prompt gets entered: your speech becomes a written prompt, and the exchange itself remains a written one.